# How subscriptions begin and end in MCP Events

In the MCP Events extension, defined by SEP-3415 (created 2026-10-05, Final) for protocol revision `2026-07-28` and later, a subscription is a client's interest in a named event type with certain arguments. Its lifecycle depends on the delivery mode, and the three modes place different demands on the server.

Polling has no subscribe step at all. The client sends `events/poll` with three things: the event name, the arguments and a cursor, the opaque server-defined marker that lets a client resume. On the first call the cursor is `null`, and that call bootstraps the subscription. The protocol requires the server to hold no state for it.

Under push, the subscription and the request are tied together. For each subscription the client opens its own long-lived `events/stream` request, so three subscriptions mean three requests. The transport determines the path that events take: the response stream of that request on Streamable HTTP, and notifications on stdout for stdio. Once the client closes or cancels the request, the subscription is over. Whatever state the server kept is scoped to that request's lifetime.

A webhook subscription depends on no open connection, which fits its purpose: remote servers for which a long-lived connection is impractical. The client registers a callback URL through `events/subscribe`, after which the server POSTs events there as they happen. A TTL bounds the subscription's life. The client proposes a lifetime at subscribe time and the server decides what to grant, which may be no expiry. With any finite grant, the client keeps the subscription alive by repeating `events/subscribe` before the TTL passes. If the refreshes stop, the subscription expires and the server takes back its resources.